**Two of my workers may update the same memory. Can I make an update apply only if the content is still what I expect?**

Use the optional `precondition` body parameter on the Claude API's beta Update a Memory endpoint (`POST /v1/memory_stores/{memory_store_id}/memories/{memory_id}`). A precondition is a condition that the memory must meet for the update to apply. Its type is `content_sha256`, and it carries the hash that you expect the stored memory to have.

When the condition fails, the request fails with HTTP status 409, so handle that status in each worker. This check is opt-in. A request that omits `precondition` updates the memory unconditionally.